A 403 on a Claude API call from a program inside a Claude Code session can come from the organization that owns the API key. Behind the self-hosted Agent Proxy, a call made with a key from a different organization can be refused that way. This catches teams that use their own keys too: a session belongs to the claude.ai organization, so a key created in Claude Console is treated as coming from another organization.